**Q: Someone pasted our agent identity `signing-key.pem` from self-hosted Claude Managed Agents into a public repo. Is restarting with a fresh key enough?**

No. Receivers, the MCP servers and gateways that verify agent tokens, accept the leaked key until they get a new key set. Act right away:

1. Publish a key set that holds only a new key, and clear your web host's cache.
2. Restart every server with the new key, keeping the leaked one out of `published_key_files`.
3. Check that each server logs the new key's ID as `signing_key_id`.
4. Have each receiver's owner fetch or paste the new set now.
5. Have that owner confirm that every instance dropped the leaked key, and then revoke each session or credential issued for your tokens.